**Q: If I mention my salary in passing, does Claude Desktop on 3P block it from being saved to memory?**

There's an instruction but no enforced block. In Claude Desktop 20.10192.0 or later on third-party (3P), Claude is instructed to save private details, such as health conditions, pay, or ID numbers, only when you ask it to remember them. It is also instructed to save what you said and not its own conclusions. From version 20.12914.0, Claude is instructed to update a private detail that a memory file already holds when you say that the detail has changed.

These are instructions to Claude. Claude Desktop doesn't check the memory files against them.